To offer Claude a function such as `get_coordinates` from Go, the request's `Tools` field must receive a `[]anthropic.ToolUnionParam`. Each element points, through `OfTool`, to the definition holding the tool's name, description and input schema, which the Anthropic Go SDK calls `anthropic.ToolParam`. Given `toolParams`, a slice of such definitions, and a `messages` history:

```go
tools := make([]anthropic.ToolUnionParam, len(toolParams))
for i, toolParam := range toolParams {
	tools[i] = anthropic.ToolUnionParam{OfTool: &toolParam}
}
message, err := client.Messages.New(context.TODO(), anthropic.MessageNewParams{
	Model:     anthropic.ModelClaudeOpus5_6,
	MaxTokens: 1024,
	Messages:  messages,
	Tools:     tools,
})
```